**Q: I update all our Zoom users with one `Promise.all`. I suspect that burst is risky for rate limits. Am I right?**

You are. The Zoom plugin's rate-limits reference, part of Anthropic's knowledge-work-plugins repository, warns that bursting all requests at once with `Promise.all` may hit the rate limit. Its recommendation is to distribute the requests over time. The example swaps the burst for a loop that awaits each update and then calls `sleep(100)`, leaving 100 ms between requests.

```javascript
// DON'T: Burst all requests at once
await Promise.all(users.map(u => updateUser(u)));  // May hit rate limit

// DO: Distribute over time
for (const user of users) {
  await updateUser(user);
  await sleep(100);  // 100ms between requests
}
```